"I uploaded my quote-writing instructions, but Claude still writes quotes its own way," a landscaping contractor complains. Her upload is a custom skill, a packaged folder with a skill.md file, and it needs testing after upload.

First she enables the skill in her skills list. Next she tries several different prompts that should trigger it, such as "draft a quote for a patio" and "price this hedge job." For each one, she reviews Claude's thinking to confirm that it is loading the skill. If Claude isn't using it when expected, the thing to iterate on is the skill's description, because Claude relies on that field to determine when to invoke a skill.

She also confirms that code execution is enabled, which skills require on Free, Pro, Max, Ultra, Team and Enterprise plans.